New users cannot be provisioned into a Claude organization through SSO unless seats are available, and making sure of that falls to an Owner or Primary Owner. Anthropic's advice is to watch seat usage and add seats ahead of need. An organization that also wants incoming users placed straight into a particular role and seat tier can do so under just-in-time (JIT) provisioning or Enterprise-only SCIM provisioning by turning on group mappings.